**Cancel a Message Batch (Claude API, beta)**

Cancel a Message Batch is the endpoint of the Message Batches API that stops a batch of requests submitted to the Claude API. It is called with the POST method on this path:

```
POST /v1/messages/batches/{message_batch_id}/cancel
```

The path takes one parameter, `message_batch_id`, a string holding the ID of the Message Batch to cancel. An ID looks like `msgbatch_013Zva2CMHLNnXjNJJKqJ2EF`. The call works only while the batch's processing has not yet ended.